An alert that fits none of a team's familiar incident patterns has to be worked out from first principles, meaning by reasoning from the evidence rather than by recognizing a known case. Anthropic's oncall-kit repository on GitHub includes an invented incident thread built around that situation: a `cert-expiry` alert fires, and the fictional on-call engineer writes "one of our usual four? — no, none match; going first-principles." This thread is a test fixture, not a record of a real outage, and it is stored as INC-2045 at `test-fixtures/corpus/threads/INC-2045.md`.